An IT administrator at a school district is automating backend tasks on the district's own Zoom account. Before writing any code, she wants to confirm from a terminal that her app's credentials can produce a token.

That case calls for the S2S (server-to-server) flow, and the OAuth 5-Minute Preflight Runbook in the partner-built Zoom plugin for Claude gives the request. It is a POST to `https://zoom.us/oauth/token`. The `Authorization: Basic` header holds the client ID and client secret, joined by a colon and base64-encoded. The content type is `application/x-www-form-urlencoded`, and the body carries the grant type and account ID.

```bash
curl -X POST "https://zoom.us/oauth/token" \
  -H "Authorization: Basic $(printf '%s:%s' "$ZOOM_CLIENT_ID" "$ZOOM_CLIENT_SECRET" | base64)" \
  -H "Content-Type: application/x-www-form-urlencoded" \
  -d "grant_type=account_credentials&account_id=$ZOOM_ACCOUNT_ID"
```

A working setup returns JSON with `access_token`.